Aisha inherited a Model Context Protocol (MCP) client with an odd loop: after starting a background job, it asks for the job several times "just in case", because nobody could tell whether a missing job had been lost or was still being saved.

Under the MCP Tasks Extension (SEP-2663, created 2026-04-27), that loop is unnecessary. A task is the handle a server may return for `tools/call` in place of a final result, and its creation is strongly consistent. Clients never need speculative `tasks/get` requests to work out whether a task was silently dropped or simply not created yet. Aisha can delete the guesswork and poll normally.

The guarantee raises latency costs in distributed systems that did not already behave this way, but it simplifies clients and removes a source of undefined behavior. The SEP is Final and historical; the current specification has the authoritative rules.